An "export as PDF" button in a home-renovation estimator should produce the entire conversation between homeowner and agent. The first version connects to the live feed and collects what comes through, and for finished projects it yields an empty document.

Claude Managed Agents offers two different reads of a session. The SSE stream, `GET /v1/sessions/{id}/events/stream`, gives only live events from the moment of connection onward. The full history comes from `GET /v1/sessions/{id}/events`, which is what an export needs. In Python:

```python
history = client.beta.sessions.events.list(session_id=session_id)
for ev in history:
    add_to_pdf(ev)  # the app's own function
```

The list is paginated, so code making raw HTTP calls must read every page to cover a long project. The stream remains the right tool for the screen where the homeowner watches a new estimate arrive.